**Code review: fetching developers and admins from a Console organization**

The script under review calls the Claude API's beta List Users endpoint, `GET /v1/organizations/users`, to collect every developer and admin in a Console organization. The submitted request:

```bash
curl -G https://api.anthropic.com/v1/organizations/users \
    -d 'limit=5000' \
    --data-urlencode 'roles[]=developer' \
    --data-urlencode 'roles[]=owner' \
    -d "before_id=$LAST_ID" \
    -H "Authorization: Bearer $ANTHROPIC_API_KEY"
```

**Comment 1, page size.** `limit=5000` is out of range. The parameter sets users per page, runs from 1 to 1000, and defaults to 20. Use 1000 at most and keep paging for the remainder.

**Comment 2, role value.** `owner` is not among the values that Console and API organizations accept. Their list is `user`, `developer`, `billing`, `admin` and `claude_code_user`. The intended value here is `admin`. Repeating `roles[]` is correct as written: the values are OR'ed, so one request covers members whose `role` matches either.

**Comment 3, cursor direction.** `$LAST_ID` holds the previous response's `last_id`, the final ID in its `data` array. That value pairs with `after_id`, which returns the page right after the named object. The `before_id` parameter goes the other way, returning the page right before an object, and its partner is `first_id`, the opening ID in `data`.

The revised request:

```bash
curl -G https://api.anthropic.com/v1/organizations/users \
    -d 'limit=1000' \
    --data-urlencode 'roles[]=developer' \
    --data-urlencode 'roles[]=admin' \
    -d "after_id=$LAST_ID" \
    -H 'anthropic-version: 2026-10-21' \
    -H "Authorization: Bearer $ANTHROPIC_API_KEY"
```

The first call in the loop should leave `after_id` out, since no cursor exists yet.